A finance partner preparing the quarterly engineering budget notices that the spending shown on the team's AI coding dashboard doesn't match what she expected. She asks which number she should put in her report.

The troubleshooting guide in Anthropic's anthropics/claude-code-monitoring-guide repository answers under "Incorrect Cost Calculations" with a note: Claude Code cost metrics are approximations. It lists no command for this problem and instead points to where official billing is found, which depends on the provider:

- Anthropic API users check the Anthropic Console.
- AWS users check AWS Cost Explorer.
- Google Cloud users check GCP Billing.

Her company uses Claude Code through AWS, so the official figure for her report comes from AWS Cost Explorer. The dashboard's cost metric remains an approximation and may differ from the billed amount.